A WordPress developer may need to begin a fresh plugin from wordpress-plugin-boilerplate, raise an existing plugin or theme repository to the boilerplate's standard, or get a plugin past WordPress.org review. One Claude marketplace plugin lists a command for each of these cases, in that order:

```
/wp-repo-standard:new
/wp-repo-standard:adopt
/wp-repo-standard:submit
```

The plugin that supplies all three commands is called WP Repo Standard.